`AnthropicClient` in the Anthropic C# SDK cannot call the Claude API without a credential; a request that lacks one gets a 401 error from the API. The credential does not have to come from the `ApiKey` or `AuthToken` options, however. The client is able to find one from a CLI sign-in or from Workload Identity Federation, so both options can be left unset in those setups.